Once everything inside a `slab/` object has outlived its retention period, and not before, Anthropic deletes that object from a Claude Platform organization's Amazon S3 bucket in the Enterprise Frontier Safeguards (EFS) beta. The result in the versioned bucket is a delete marker over an old version that still exists, and the bucket's lifecycle rules are left to remove that version. Anthropic makes these deletes, along with its deletes under `media/`, through the maintenance role.